Verifying an LLM-powered Zoom Team Chat bot means checking several behaviors. Does it answer queries written in natural language? Does a chat command produce a meeting, and do the meeting's details come back to Team Chat? Do buttons set off the right actions? Beyond those, intent parsing of the LLM's response has to be correct, failed API calls need error handling, and multi-turn conversation needs support. These seven checks form the Testing Checklist of the Zoom plugin's Team Chat bot use case, published in anthropics/knowledge-work-plugins on GitHub.